A security architect is reviewing a proposal to let an agent process valuation files that outside general partners (GPs) send in. Her first question is which parts of the system ever see those outside files.

The Valuation Reviewer managed-agent template in Anthropic's anthropics/financial-services repository starts from the position that "GP-provided valuation packages are untrusted." It answers with three-tier isolation:

| Tier | Touches untrusted docs? |
|---|---|
| `package-reader` | Yes |
| `valuation-runner` / Orchestrator | No |
| `publisher` | No |

Only `package-reader` handles the untrusted documents. That tier has no connectors and just the `Read` and `Grep` tools. The read-only portfolio connector belongs to `valuation-runner` / Orchestrator, and the `Write` and `Edit` tools belong to `publisher`, so both of those capabilities sit in tiers that never touch a GP package.